**Q: Our team moved to Google Cloud's Agent Platform for Claude, and now voice dictation is unavailable in the Claude Code VS Code extension. I figured everything worked the same on any provider. Did I misconfigure something?**

This is expected, and features do differ by how you connect. When the Claude Code extension for VS Code runs on a third-party provider, meaning Amazon Bedrock, Google Cloud's Agent Platform, or Microsoft Foundry, features that need a claude.ai account aren't available. Voice dictation is one of them. Other examples are plan usage bars, which show your plan limits, and resuming cloud sessions from claude.ai. For usage on a provider, typing `/usage` in the prompt box shows the session's cost and token usage instead.